A request for no thinking and a request for top effort can't be combined on Claude Haiku 5.5 or Claude Opus 5. The Claude API lets these two models run without thinking up to `high` effort and answers with a 400 at `xhigh` or `max`. A developer might try dropping the thinking field on Claude Opus 5, but that yields adaptive thinking, which is the model's default, and turns nothing off. Thinking is actually switched off by `thinking: {type: "disabled"}` with `effort` kept at `high` or lower.